**Why a wildcard before the subcommand triggers a warning**

A Bash allow rule whose wildcard comes ahead of the subcommand also matches options inserted before that subcommand. For that reason, Claude Code warns at startup about rules of this shape:

```
Bash(git * main)
```

Users who want to see or change the rules of the auto mode classifier have a separate place to do it: the Auto mode tab inside `/permissions`. Both the warning and the tab were added in Claude Code 2.1.246.